**Setting up a polyglot repo. What's the install line for each Anthropic SDK?**

Each Anthropic client SDK for Claude installs through its language's own tooling:

- **Python** (PyPI): `pip install anthropic`
- **TypeScript** (npm): `npm install @anthropic-ai/sdk`
- **C#** (NuGet): `dotnet add package Anthropic`
- **Go**: `go get github.com/anthropics/anthropic-sdk-go/v2`
- **Java** (Maven Central): `implementation("com.anthropic:anthropic-java:3.27.0")`
- **PHP** (Packagist): `composer require "anthropic-ai/sdk" "guzzlehttp/guzzle:^7"`
- **Ruby** (RubyGems): `bundle add anthropic`

Package names differ by ecosystem, so copy them exactly. Python and Ruby use plain `anthropic`, npm uses the scoped name `@anthropic-ai/sdk`, the Go path ends in `/v2`, and the PHP command installs `guzzlehttp/guzzle:^7` alongside `anthropic-ai/sdk`. The Java entry is a dependency declaration for your build file rather than a shell command.